After working through the familiar ways to speed up a Claude API application, a developer may ask what is left. Something may have shipped since the application's current model came out. Whatever turns up gets no special treatment: read its documentation page, classify it by what it changes as a request and display setting, a loop and output change, or a tradeoff, and hold it to the same eval rule as known levers. The places to search are the Claude Platform features overview and the release notes, reading entries dated from that model's release onward.